`tunnel-ca` and `tunnel-tls` hold your own certificate authority (CA) and your own server certificate in a Helm install of a Claude Enterprise MCP tunnel. Three more Kubernetes Secrets complete the set of credentials: `mcp-tunnel` has the CA and server certificate that setup stores, `tunnel-connect` has the connect token, and `tunnel-setup` has the setup token. Expect a different name if you've replaced a connect token or your own CA.